**Q: We run Cowork through a gateway. My understanding is that a new task can't reuse any cached instructions from earlier tasks. True?**

No, a new task can reuse part of them. Claude Desktop v18.19841.1 (2026-12-01) improved prompt caching in Cowork for third-party (3P) deployments with Bedrock, Vertex AI, Foundry and gateways. With that release, the instructions that every task shares began to be cached apart from each task's own instructions. Because the shared portion is separate, a new task can reuse it. Your gateway setup is covered, as are deployments on those three providers.